**Q: I've heard the commerce-agents merchant agent is told not to price specific dates off a season average. True?**

True. The pricing-promotions skill in Anthropic's anthropics/commerce-agents repository tells Claude to anchor a date-bound recommendation on occupancy or sell-through pace for the dates in question rather than on a season average. Two further instructions shape the result. The recommendation is given per date range or tier, each with the dates or the days-out figure that drives it. And any range that the pace does not support is left alone, so a recommendation can touch some date ranges and leave the others unchanged.